Claude Opus 4.1, Opus 4, Sonnet 4.5 and Sonnet 4 are retired except on certain platforms, where they keep prompt caching prices. Opus 4.1 remains on Claude Models on Google Cloud (Google managed) and Bedrock, and Opus 4 only on Google managed. Both cost $15 base input, $18.75 for 5-minute writes, $30 for 1-hour writes, $1.50 for hits and $75 output per million tokens. Sonnet 4.5 remains on Amazon Bedrock (bedrock-runtime), and Sonnet 4 on Google managed; each costs $3, $3.75, $6, $0.30 and $15.